Each time the staging cluster for a wind-farm monitoring product is rebuilt, someone opens a browser, copies a token and runs certificate commands so Claude can reach the turbine-status MCP (Model Context Protocol) server again. The team wants the person out of that loop.

Programmatic access for MCP tunnels on Claude Platform (research preview, access on request) removes the hand-copying of long-lived secrets. The setup component, a `setup` binary that runs alongside the tunnel containers, does four things. It authenticates to the Tunnels API through Workload Identity Federation, fetches the tunnel token, generates a CA and server certificate locally, and registers the CA with Anthropic.

There is one prerequisite: a federation rule with the `workspace:manage_tunnels` scope. Without that rule this mode doesn't work. In Helm it corresponds to Managed mode, `setup.enabled: true`, which is the default.